**Meeting Reports and Webinar Reports Compared (Zoom Meetings API)**

Reports on a single meeting and reports on a single webinar have the same shape in the Zoom Meetings API. The endpoint inventory in the Zoom plugin for Claude (`meetings.md`, in `anthropics/knowledge-work-plugins`) shows five operations for each: one detail report and four subpaths. The table gives the operation ID, the name assigned to each operation.

| Report | Under `/report/meetings/{meetingId}` | Under `/report/webinars/{webinarId}` |
|---|---|---|
| Detail (no subpath) | `reportMeetingDetails` | `reportWebinarDetails` |
| `/participants` | `reportMeetingParticipants` | `reportWebinarParticipants` |
| `/polls` | `reportMeetingPolls` | `reportWebinarPolls` |
| `/qa` | `reportMeetingQA` | `reportWebinarQA` |
| `/survey` | `reportMeetingSurvey` | `reportWebinarSurvey` |

Moving from one column to the other changes `meetings` to `webinars` and `{meetingId}` to `{webinarId}` in the path, and `Meeting` to `Webinar` in the operation ID. The Q&A report shows the symmetry:

```
GET /report/meetings/{meetingId}/qa
GET /report/webinars/{webinarId}/qa
```

These ten operations belong to the Reports tag, which counts 23 operations in total. The method never varies across the tag: all 23 use GET, all sit under the `/report/` prefix, and all are relative to `https://api.zoom.us/v2`.

Two further reports start from users rather than from an event. `GET /report/users` (`reportUsers`) gets active or inactive host reports. `GET /report/users/{userId}/meetings` (`reportMeetings`) gets meeting reports for one user. That second operation ID is easy to misplace: `reportMeetings` belongs to the path that takes `{userId}`, whereas the path that takes only `{meetingId}` is `reportMeetingDetails`.